**Do I need to generate a replacement after deleting the worker token key?**

*We changed the key that signs workers' tokens after the backup, and I'm now restoring self-hosted Claude Managed Agents. I don't want to boot with no key.*

No, the server creates a new key at startup once the restored one is gone. Since you replaced the key after the backup, delete the restored copy before starting the server.

For Kubernetes, connect to `<database>` as `<role>` (both named in your connection string) and run:

```sql
DELETE FROM store_config WHERE key = 'worker_token_key';
```

For Docker Compose, run this in the old Compose directory:

```bash
echo "DELETE FROM store_config WHERE key = 'worker_token_key';" \
  | docker compose exec -T postgres sh -c 'psql -U "$POSTGRES_USER" -d "$POSTGRES_DB"'
```